The Sprites listing in the Claude marketplace makes a claim about where code should run. It says that when someone is working with Claude on their "next great idea", Sprites are the simplest answer for "where should I run a blob of code". This is the listing's own assessment. The same listing describes a Sprite as a persistent Linux computer offering hardware-isolated execution for arbitrary code.